A price-comparison agent fetches dozens of product listings through its tools during one shopping session. Once it has extracted a price, the raw listing is clutter. The developer doesn't want those old listings boiled down into prose; he wants them removed according to a rule, while the conversation itself stays unsummarized.

Context editing is the Claude API feature for this. It clears old tool results or old thinking blocks by rule instead of summarizing them.

Compaction, which is in beta, is the neighboring feature and does a different job: it replaces the older turns of a conversation with a summary that Claude writes on the server. The choice follows from what should happen to the old material. Stale product listings that can simply be cleared call for context editing. If the shopper's earlier discussion had to be condensed into a summary, compaction would be the fit.